Eight servers handle commands for a smart-home assistant, and each keeps its own tally of calls made to the Claude API. The tallies don't add up across machines, so the fleet keeps running into 429 errors that no single server saw coming.

Claude API responses report the request rate limit directly, in three headers:

| Header | Meaning |
| --- | --- |
| `anthropic-ratelimit-requests-limit` | Maximum requests allowed within any rate limit period |
| `anthropic-ratelimit-requests-remaining` | Requests left before being rate limited |
| `anthropic-ratelimit-requests-reset` | Time when the request limit is fully replenished, in RFC 3339 format |

A server can drop its private counter and slow down as the remaining value falls. The reset value is a timestamp, not a number of seconds. It marks full replenishment: the API uses a token bucket algorithm, so capacity refills continuously rather than at fixed intervals.